**What to tell Claude Sonnet 5.5 so that it searches before answering**

Getting up-to-date answers from Claude Sonnet 5.5 takes a system prompt instruction with two parts, assuming the model has a search tool. One part asks it to verify specifics that could have shifted since training, like what is allowed, required, or charged, and includes the phrase "even when you feel confident." The other addresses researched deliverables: for a report or a comparison, the model should collect current sources and not write from what it learned in training. Together they form the search-tool instruction for chat and knowledge work.